**Q: My podcast is full of "ums," dead air, and a noisy fan in the background. What can Descript's Claude plugin do about that?**

Audio cleanup is one of the listed features of the Descript plugin for Claude. It removes filler words and long pauses, which covers the "ums" and the dead air. For background noise such as your fan, it uses a feature called Studio Sound to reduce the noise. One of the listing's suggested prompts shows the style of request: "Remove the ums and long pauses, then cut this to 3 minutes."